# How to keep a custom Microsoft Foundry address for Claude Code with the Enterprise Admin Console

These steps apply when the console's provider is Microsoft Foundry and the computers' Claude Code managed settings set a Foundry key (`ANTHROPIC_FOUNDRY_API_KEY` or `ANTHROPIC_FOUNDRY_AUTH_TOKEN`) with `ANTHROPIC_FOUNDRY_BASE_URL`. Left alone, a sign-in overrides that address, and Claude Code refuses every Foundry request.

1. **Check the credential kind.** A cloud credential in the managed settings normally stops Claude Code from using a connection that has a Foundry base URL. Setting the same address in both places avoids this, but only if **Credential kind** isn't **Identity provider sign-in (OIDC)**.
2. **Match the addresses.** Leave `ANTHROPIC_FOUNDRY_BASE_URL` in the managed settings, and enter that address in **Azure AI Foundry base URL** on the **Connection** page.
3. **Remove `ANTHROPIC_FOUNDRY_RESOURCE` if it's there.** Foundry requests fail when both variables are set.
4. **Clear custom request headers** from the managed settings and the **Connection** page.
5. **Ask developers to start Claude Code again.**

To give up the address instead, replace `ANTHROPIC_FOUNDRY_BASE_URL` with `ANTHROPIC_FOUNDRY_RESOURCE`, set to the resource on the **Connection** page.

The base URL field also changes how Claude Code treats other variables in the managed settings:

| Variable | Field empty | Field filled in |
| - | - | - |
| `AZURE_CLIENT_ID`, `AZURE_AUTHORITY_HOST`, `AZURE_TOKEN_CREDENTIALS` | In-app Entra ID sign-in isn't used or offered | The sign-in isn't stopped |
| `ANTHROPIC_FOUNDRY_API_KEY`, `ANTHROPIC_FOUNDRY_AUTH_TOKEN`, `AZURE_CLIENT_SECRET`, `AZURE_CLIENT_CERTIFICATE_PATH`, `AZURE_FEDERATED_TOKEN_FILE`, `AZURE_PASSWORD`, `AZURE_CONFIG_DIR`, `AZD_CONFIG_DIR`, `IDENTITY_ENDPOINT`, `MSI_ENDPOINT`, `AZURE_POD_IDENTITY_AUTHORITY_HOST` | In-app Entra ID sign-in isn't used or offered | Counts as a cloud credential, so the connection isn't used until you match the addresses or remove the credential |